Zero data retention excludes a session from the Compliance API's session transcripts whenever it is in effect for that session. HIPAA readiness restricts coverage in another way. An organization that has it enabled receives data for local sessions (those run on users' machines) from Cowork and Claude Code only, and that data is stored for 30 days.